Most questions sent to a home-renovation planner are routine, so a quick model handles them. For the occasional tricky layout, the developer built a workaround that halts the reply, sends the problem to a stronger model, and stitches the two outputs together.

Claude Platform's advisor tool is made for this pattern. It involves two roles. The executor is the faster model that produces the response, and the advisor is a higher-intelligence model. The tool lets the executor consult the advisor mid-generation, while the response is still being written.

Advisor is a server tool, so it runs on Anthropic's infrastructure and the planner needs no handler code for the consultation. As with other server-side tools, additional usage-based charges can apply on top of input and output tokens.